Tomás photographs weddings and usually answers new inquiries the next evening, around 30 hours after they arrive. With little money to spend, he asks which improvement to tackle first. The growth-pulse skill in Anthropic's small-business plugin has a measure that speaks to this: response speed, the median time to a first response.

By default it is green under 1 hour, yellow at 1 to 24 hours, and red over 24 hours, so a 30-hour median is red. The skill's thresholds file says response speed "deserves attention out of proportion to its size" and gives two reasons: inbound leads go cold fast, and it is the cheapest thing on the list to fix. Like the file's other cutoffs, these are small-business defaults that should be tuned to the owner's actual targets.